**Does opening Claude Desktop make a member active?**

Launching Claude Desktop and sending nothing is not enough for a Claude for Government member to be treated as active; Claude has to have answered one or more of that member's requests during the period. The rule covers earlier periods as well as new ones. It took effect with release 2026.11.03.1 and governs the active user counts in both the Organization Analytics connector and the Analytics page.